A high school AP JavaScript class, with code written by pen and paper, was the most recent programming experience of one founder; the other had studied ML and mathematics in college. Without a traditional engineering background between them, Tanner Jones and Aleksander Mekhanik started a company in April 2025 to address regulatory code complexity, with Jones as CEO. The company is Vulcan Technologies, a member of Y Combinator's S25 batch, whose story Anthropic told in a November 17, 2025 article about Claude Code.